**How do I force-install a plugin for developers on the Claude Code CLI?**

*I've run our Claude Team organization's plugin availability from Organization settings for a while. Is the terminal policy in there too?*

Plugin policy for the Claude Code command line lives in Claude Code managed settings, which are separate from plugin availability. The availability settings in **Organization settings** on Team and Enterprise plans decide which plugins members can use in claude.ai and Cowork. Managed settings are what you want for the command line, and they let your organization do three things there: allowlist marketplaces, force-install plugins, and turn account sync on or off. For your case, set the force-install in managed settings.